# Questions about headers on Claude API telemetry destinations

A telemetry destination is an OpenTelemetry collector endpoint that an organization registers through the Claude API's beta organization endpoints. Its optional `headers` parameter maps header names to string values.

**What are the headers for?**
The API attaches them to every delivery. The typical use is the collector's authentication header, for example `authorization`.

**Can I read a token back after registering it?**
No. Values are write-only and never appear in a response. The destination object lists only `header_names`.

**How many can I register, and how large can they be?**
Up to 20 headers. A name can have 128 characters at most, and a value 4,096. Added together, all names and values must fit in 16,384 bytes, so four values at the full 4,096 characters would leave no room for their names.

**Which characters are allowed in a value?**
Printable ASCII, with no space at the beginning or the end.

**Can I send both `X-Team` and `x-team`?**
No. Two names can't differ only in case.

**Why was my header name rejected?**
It may be reserved. Examples include `host`, `cookie` and `user-agent`, along with any name that starts with `content-`, `proxy-`, `x-forwarded-` or `anthropic-`. An underscore counts as a hyphen for this check, so `x_forwarded_for` is rejected as well.

**Must I resend the headers when the traces path changes?**
Not when `traces.endpoint_url`, the full URL for a collector with a non-standard traces path, is the only thing that changes. The registered headers are kept. Setting that field to `null` on update removes it, and traces then go to the destination's `endpoint_url` with `/v1/traces` appended.